**ZDR eligibility of browser use**

Zero data retention (ZDR) is available for the Claude browser use tool (`browser_toolset_20260801`), with restrictions that apply to Covered Models. Retention concerns what you return: screenshots, page text and tab state become part of the API request content and follow your ZDR arrangement if one exists, or the standard retention policy otherwise. The browser session, its downloads and uploaded files remain in your own environment.